When a teammate describes a bug in a Slack channel, the report can be handed to Claude right there by mentioning `@Claude`. What returns is a pull request in draft form. GitHub is the requirement for this to work, with the organization granting repositories to the Claude GitHub App. Going from a channel bug report to a draft pull request is one of the common uses of Claude Tag, available on Team and Enterprise plans.